**A coworker says that canceling a Claude batch wipes out everything it already produced. Is that true?**

Your coworker is mistaken. A canceled batch in the Message Batches API finishes with a `processing_status` of `ended`, the same final status a normally completed batch has, and it might contain partial results for requests that were processed before the cancellation. Partial results aren't guaranteed, since they depend on what had been processed by then.

Once the status is `ended`, go through the results, for example with `client.messages.batches.results` in the Python SDK. Requests that were stopped before being sent to the model have the result type `canceled`, and you aren't billed for those. Match each result to its request by `custom_id`, because results can arrive in any order.